# Saved **Allow for all tasks** approvals survive admin settings

**Allow for all tasks** approvals, which users of Claude Desktop on 3P save on their devices for plugin MCP server tools, aren't deleted by administrator settings. A setting such as `"ask"` on the tool or `mcpPersistentAlwaysAllowEnabled` set to `false` only stops Claude from using them while it is in force. When the administrator lifts the setting, Claude uses each saved approval again.